**Explaining each argument of a custom tool**

Rafael wrote a shipping-quote tool for his warehouse agent, and its description has grown into one long paragraph explaining that weight is in kilograms and that the destination is a country code. He would rather attach each explanation to the parameter it concerns.

The Claude Agent SDK for Python has supported this since version 0.1.52. That release made the `@tool` decorator and `create_sdk_mcp_server` support `typing.Annotated` for per-parameter descriptions in JSON Schema, the format that describes a tool's inputs. `Annotated` is Python's standard way of pairing a type with extra information:

```python
from typing import Annotated

Annotated[float, "Parcel weight in kilograms"]
Annotated[str, "Destination country code"]
```

Rafael upgrades to 0.1.52 or later, uses annotated types like these for the tool's parameters, and trims the overall description back to what the tool does.